The Market Researcher, Earnings Reviewer and Model Builder are the research and modeling agents in Claude for Financial Services (`anthropics/financial-services`). Given a sector or theme, the Market Researcher produces an industry overview, competitive landscape, peer comps and an ideas shortlist. The Earnings Reviewer goes from an earnings call and filings to a model update and then a note draft. The Model Builder builds DCF (discounted cash flow), LBO (leveraged buyout), 3-statement and comps models live in Excel.